**Worked Example: Scoring a Hypothetical Company on Anthropic's Readiness Matrix**

Anthropic's Enterprise AI Transformation Guide includes a matrix that rates an organization from 1 to 6 on eight dimensions. This example follows an imaginary company through the exercise, and all of its scores are illustrative.

*Data infrastructure.* The matrix gives 1-2 for legacy systems with limited cloud, 3-4 for hybrid cloud with basic DevOps, and 5-6 for a cloud-native setup with a strong engineering team. The company runs a hybrid cloud with basic DevOps, so it lands in the middle range and records a 4.

*AI/ML maturity.* Here the low range describes no AI experience and exploratory work, the middle range describes initial ML (machine learning) models in production, and the top range describes multiple AI applications deployed. The company has just put its first models into production and records a 3.

After rating the other six dimensions, its scorecard reads:

| Dimension | Score |
|---|---|
| Executive commitment | 3 |
| Data infrastructure | 4 |
| Technical capabilities | 2 |
| Change management | 2 |
| Cross-functional collaboration | 3 |
| AI/ML maturity | 3 |
| Risk and compliance | 3 |
| Budget and resources | 2 |
| **Total** | **22** |

A total of 22 falls within the 16-29 point band, which the scoring guide calls Moderate Readiness. For an organization in that band, Anthropic advises starting with 3-5 strategic pilots while addressing foundational gaps. This company's three lowest scores are in technical capabilities, change management, and budget and resources.